"The request class kept its name, so the rest should too." That was the reasoning of a developer moving a greenhouse monitoring assistant onto the Claude API's beta Messages endpoint in C#. After the `using` line was swapped, `MessageCreateParams` still compiled, but the declarations for user turns and tool calls did not.

In the Anthropic C# SDK (version 13.1.0), naming inside `Anthropic.Models.Beta.Messages` is mixed. Some types, including `MessageCreateParams`, are unprefixed, while message and block types carry `Beta`. A user turn is a `BetaUserMessageParam`, the response is a `BetaMessage`, a tool call from Claude is a `BetaToolUseBlock`, and all block param types (the request-side blocks, such as `BetaContentBlockParam`) are prefixed as well.

With `betaParams` as the beta `MessageCreateParams`, the greenhouse code reads:

```csharp
using Anthropic.Models.Beta.Messages;

BetaMessage resp = await client.Beta.Messages.Create(betaParams);

foreach (BetaContentBlock block in resp.Content)
{
    if (block.TryPickToolUse(out BetaToolUseBlock? tu))
    {
        Console.WriteLine("tool call received");
    }
}
```